**Rust Analyzer LSP is installed in Claude Code. What do I actually type?**

You ask Claude in plain language. The marketplace listing for the Rust Analyzer LSP plugin, which integrates the official Rust language server with Claude Code, gives four example requests:

- "analyze this Rust code"
- "find all references to this function"
- "go to the definition of this struct"
- "check for clippy warnings in my project"

The second and third requests match the plugin's find-all-references and go-to-definition features. The last one draws on its diagnostics from clippy, the Rust linter. These requests apply once the plugin is installed, and it activates automatically when you work with Rust files.